Three placeholders must be filled before the Claude Cookbook's test-case request can go to Claude: the user's template, the newline-separated variable names from `construct_variables_names`, and the tagged output skeleton from `construct_variables_block`. A fourth, `{{EXAMPLES}}`, exists when the user supplies examples, and it receives each example's XML from `construct_example_block`, joined by newlines. The Python notebook on synthetic test data does all of this with a chain of string `.replace()` calls. Here is the no-examples branch:

```python
return (
    synth_test_data_prompt_template_without_example.replace(
        "{{PROMPT_TEMPLATE}}", prompt_template
    )
    .replace("{{CONSTRUCT_VARIABLES_NAMES}}", construct_variables_names(prompt_template))
    .replace("{{CONSTRUCT_VARIABLES_BLOCK}}", construct_variables_block(prompt_template))
)
```